**Q: When I create a plugin for my organization with the Claude API, the first version gets created in that same call, right?**

Right. The Claude API's beta Create Plugin endpoint does both in one request: it creates an organization-owned Plugin, and it creates that Plugin's first version from the files you upload.

```
POST /v1/organizations/plugins
```

You therefore supply the first version's files at creation time and need no separate call to give the Plugin its initial version. The Plugin that results is owned by the organization. Later versions go through a different endpoint, `POST /v1/organizations/plugins/{plugin_id}/versions`, which adds a version to an organization-owned Plugin.